A database-tuning assistant rewrites slow SQL and shows administrators a summary of its reasoning. Its requests set `temperature`, `top_p` and `top_k`. Ines is moving it to Claude Opus 4.7 and wants to know which edits to expect.

She can run `/claude-api migrate`, the model-migration subcommand of the `claude-api` Agent Skill that ships with Claude Code. Three of its changes apply to Claude Opus 4.7 and equally to Claude Opus 4.8:

- It removes `temperature`, `top_p` and `top_k`, a breaking parameter change for these two models.
- It recommends `xhigh` as the `output_config.effort` starting point for coding and agentic use cases such as hers.
- It sets `thinking.display: "summarized"` to opt back into thinking summarization, which it does when reasoning is surfaced to users, as in her summary panel.